Anthropic's Prompt Engineering Interactive Tutorial, kept in the GitHub repository anthropics/prompt-eng-interactive-tutorial, is a course on writing prompts for Claude that Anthropic has stopped maintaining. A notice at the top of its README gives the reason: the tutorial "was written for models that have been retired." The same notice says that the repository will be archived on or after December 21, 2026.